A million tokens read from cache cost $0.10 on Claude Sonnet 5.5 or 5.6, and $0.20 on Claude Opus 5.5, Opus 5.6 or Fable 5.2. Writing a million tokens for 5 minutes or 1 hour costs $2.50 or $4 on those Sonnet models, $5 or $8 on those Opus models, and $10 or $16 on Fable 5.2. Base input and output run $2 and $10, $4 and $20, and $8 and $40 respectively. The read and write rates are Claude API prompt caching prices.